**Q: Which path do an Agent Skill's scripts end up at when a request runs? One helper needs to open a template that ships in the same bundle.**

A: For Skills listed in a Messages API request's `container`, the files are copied into the code execution container (the isolated environment where Skills run) at `/skills/{skill-name}/`.

The directory takes the Skill's name. Anthropic's PowerPoint Skill lands in `/skills/pptx/`. For a custom Skill, the name is the `name` value in the `SKILL.md` frontmatter, so a Skill with `name: invoice-builder` is found in `/skills/invoice-builder/`. The `skill_01...` ID that the Claude API assigned at upload identifies the Skill in the request's `skill_id` field, but it is not used as the directory name.